**Filtering user activity by project in the Claude Enterprise Analytics API: one project ID gives me a 400, and for another the activity jumps between two objects from day to day. What's going on?**

The 400 probably comes from the ID type. This filter accepts only IDs of classic projects, which bundle chats. An ID beginning with `chan_` belongs to the new projects experience and returns a 400 error.

The jumping is expected. A day's project activity is counted in exactly one place. If the user sent a chat message that day in Chat and Cowork unified (claude.ai chat with Cowork's features), all of their project activity goes in `chat_cowork_unified_metrics.chat`. On any other day it goes in `chat_metrics`. Read both locations to follow a project over time.